The Claude add-ins for Google Docs, Google Sheets, and Google Slides produce local sessions in the Compliance API, with coverage in beta for Claude Enterprise organizations. Their `product_surface` values, which identify the product in responses, are `office_agents/google_docs`, `office_agents/google_sheets` and `office_agents/google_slides`. A bare `office_agents` value does not reveal the app: it can come from these Google add-ins or from Claude for Microsoft 365.